The `$seenEventIds` lookup in a PHP reconnect loop for Claude Managed Agents is one array used in two phases. Phase one fills it with the ID of every past event from the session's listing. Phase two iterates over `$stream`, the live stream opened earlier with `streamStream()`, skips any ID already set, and records each new ID before the event is handled.

```php
$seenEventIds = [];
foreach ($client->beta->sessions->events->list($session->id)->pagingEachItem() as $event) {
    $seenEventIds[$event->id] = true;
}

foreach ($stream as $event) {
    if (isset($seenEventIds[$event->id])) {
        continue;
    }
    $seenEventIds[$event->id] = true;
    // handle the event
}
```